# Finding out which thinking blocks the Claude API discarded

A request that used to fail with "bound to a different conversation" can be made to succeed by letting the Claude API discard its invalid thinking blocks, those that fail the check on the content preceding them. On models with preserved thinking, such as `claude-mythos-5-1`, that takes the header `anthropic-beta: thinking-binding-controls-2026-08-01` and this body field:

```json
{"thinking": {"type": "adaptive", "block_binding": {"prefix_mismatch_behavior": "drop_block"}}}
```

The removal is reported back to you. To see every block that went, read the response's `input_transformations` array.